Scoping a move off Amazon Bedrock starts with one question: do you call `bedrock-mantle` or `bedrock-runtime` today? The answer sets how much work lies ahead. Review your request headers, streaming format, region availability, SDK package and client, model IDs, API format, base URL, and signing context. You can go on signing requests with SigV4, since it remains supported at the destination, Claude Platform on AWS.